A freelance marketing consultant is choosing tools for her small clients and asks what separates something that produces one batch of posts from something that keeps a business posting month after month. The worked example for the social-content-engine skill in Anthropic's small-business plugin gives its own answer through a second run, three weeks after the first, for a made-up HVAC company. In that run Claude opens the standing calendar, the plan of dated posts already on file, instead of rebuilding it. It reports six posts published, two still queued and a gap starting Jul 30. It then offers to extend from that date with more proof posts, like the before-and-after that got the most comments, at the same two a week. The example closes with its claim about this behavior: "That is the difference between a campaign generator and a content operation."